**True or false: four beliefs about `async_tools` in Claude Managed Agents**

The `async_tools` field decides whether a Managed Agents agent can continue working while its tool calls run. Test each statement before reading the verdict.

**"Setting `async_tools` to `null` is a tidy way to say off."**
False. The API rejects `null` with a 400. Off is expressed as `{"type": "disabled"}` or by leaving the field out, and the two are equivalent. Such a session's agent does nothing else until its calls have results.

**"Enabling async tools affects only the primary thread."**
False. Subagents and the threads of workflow runs get the setting too, and their waiting calls show up on the session stream as they come. The opposite belief, that every thread is included, is also wrong: an advisor's thread and an outcome evaluation's thread are outside the setting.

**"A predefined agent that never runs can't break session creation."**
False. When a create request enables async tools, the API checks the model of each predefined agent that the main agent lists, whether or not the session ever starts it. One unsupported model there yields a 400 whose `error.details.error_code` is `async_tools_unsupported`. The main agent's own model is checked after overrides have been applied. The advisor's model is skipped.

**"The field can never be changed after creation, anywhere."**
Half true. For a session it holds, since the field is create-only. A scheduled deployment is different: it accepts `async_tools` on both create and update. Every run starts a session that copies the deployment's value, so an edit shows its effect beginning with the next run.